# Pairing session: growing a calendar toolset in three steps

*Two developers are using the MCP connector, the beta Messages API feature that connects Claude to remote Model Context Protocol servers.*

**Ines:** The server is in `mcp_servers`. What is the least I can put in `tools`?

**Tomas:** This line, which enables everything the server offers with default settings:

```json
{ "type": "mcp_toolset", "mcp_server_name": "google-calendar-mcp" }
```

**Ines:** The prototype only searches and books.

**Tomas:** Then make it an allowlist. Add `"default_config": {"enabled": false}`, and switch the two tools back on with `"configs": {"search_events": {"enabled": true}, "create_event": {"enabled": true}}`.

**Ines:** Those contradict each other. Which wins?

**Tomas:** The per-tool value. The order is `configs` first, `default_config` second, system defaults last. The system defaults are `true` for `enabled` and `false` for `defer_loading`.

**Ines:** What does deferring do?

**Tomas:** With `defer_loading: true`, the model isn't sent that tool's description at the start. It is used with the tool search tool, which searches across large tool sets.

**Ines:** For the lookup version, I want search described up front, listing deferred, and nothing else on.

**Tomas:** Combine the allowlist with per-tool settings:

```json
{
  "type": "mcp_toolset",
  "mcp_server_name": "google-calendar-mcp",
  "default_config": { "enabled": false, "defer_loading": true },
  "configs": {
    "search_events": { "enabled": true, "defer_loading": false },
    "list_events": { "enabled": true }
  }
}
```

**Ines:** `list_events` doesn't mention deferring. Does it fall back to `false`?

**Tomas:** No. The values merge, so it picks up `true` from `default_config`. `search_events` overrides both fields, and all the other tools stay disabled.